Once a beta Claude API call returns, the assistant's reply has to be added to the history before the next turn is sent. Go developers may look for a `NewBetaAssistantMessage` function to build that entry, but the Anthropic Go SDK has none. The response converts itself:

```go
params.Messages = append(params.Messages, resp.ToParam())
```

In this line, `params` is the `anthropic.BetaMessageNewParams` that was passed to `client.Beta.Messages.New`, `resp` is what that call returned, and the conversion method is `ToParam`.